**Q: My MCP client fires off several calls at once. One came back asking for input and included a `requestState`. Should I attach that state to the other calls too, like a session token?**

Don't share it. In the MCP 2026-07-28 specification, a server that needs more input returns an `InputRequiredResult`, which can contain `inputRequests` (requests the client must fulfill) and `requestState` (an opaque string for the server). Both fields affect only the client's retry of the original request, and they MUST NOT be used for any other request the client may be sending in parallel.

Suppose a `tools/call` and a `resources/read` are in flight and only the `tools/call` returns an `InputRequiredResult`. Its `inputRequests` and `requestState` apply to the retried `tools/call` alone and have no bearing on the `resources/read`.